A retail chain's central IT team handles every software problem for its stores, yet none of the technicians are Admins or Owners in the company's Claude Enterprise organization. Whenever a Claude issue needs a person at Anthropic, they forward it to Lucía, an Owner, who files the ticket and relays the replies.

Lucía can stop acting as the go-between by using the Support contacts setting. To give additional users access to Anthropic's human support, she designates them in a group through organization settings. She makes sure a group containing the IT technicians exists, selects it in the Support contacts section with the feature turned on, and saves. Members of that group can then reach human support themselves. Store staff outside the designated groups continue to get AI support.